Roughly 8 points of movement, ±6 across repeats, came from sampling alone in one recorded small-set eval. Against that much variation, a Claude model and effort pairing that leads a rival by three points after one run each has not been shown to be better. What the run does indicate is whether each pairing got over the quality floor. A cost-reduction search states this as a rule for single-run reads: they are pass/fail evidence, and they are not rankings.